**Who appends the messages? Conversation state in the PHP tool runner**

A conversation with tools grows two messages at a time: an assistant turn that requests a tool, then a user turn that carries the `tool_result` blocks. The tool runner in the PHP SDK (beta) normally adds both by itself. A developer constructs it with named arguments and walks through its messages with `foreach`.

The default stops being enough when a result needs an extra field, such as `cache_control` for prompt caching. PHP exposes no callback for altering the `tool_result` block that the runner generates. The application instead executes the tool itself and assembles the block, copying the call's `id` into `tool_use_id`.

```php
$client = new Client();
$runner = $client->beta->messages->toolRunner(
    maxTokens: 1024,
    messages: [['role' => 'user', 'content' => 'Look up the warranty terms.']],
    model: Model::CLAUDE_OPUS_5_6,
    tools: [$searchDocuments],
);

foreach ($runner as $message) {
    $toolResults = [];
    foreach ($message->content as $block) {
        if ($block instanceof \Anthropic\Beta\Messages\BetaToolUseBlock) {
            $toolResults[] = [
                'type' => 'tool_result',
                'tool_use_id' => $block->id,
                'content' => $searchDocuments->run($block->input),
                'cache_control' => ['type' => 'ephemeral'],
            ];
        }
    }
    if ($toolResults !== []) {
        $runner->pushMessages(
            ['role' => 'assistant', 'content' => $message->content],
            ['role' => 'user', 'content' => $toolResults],
        );
    }
}
```

Ownership of the history changes hands at `pushMessages()`. That call flags the state as mutated, and the runner responds by skipping its automatic append for the current turn. Both messages become the caller's job, in order: first the assistant content, then the user message with the results.

The `if` handles the opposite case. A turn in which Claude calls no tool produces an empty array, nothing is pushed, and the unmodified state lets the loop finish.